If an interactive page built in Claude has to leave Claude as an HTML file, expect three kinds of features to stop working in the copy: saving entries, using Claude inside the page, and using connected tools. To produce the file from a custom artifact, open its title menu, choose Export, and select HTML.